"Confirm SDK Capability Usage" is step 4 of the Zoom Apps SDK 5-Minute Preflight Runbook, found in the partner-built Zoom plugin in the anthropics/knowledge-work-plugins repository. Its rule is that a Zoom App should call an SDK API only when that API is supported in the current context and capability set. To learn what is supported, the runbook tells the developer to inspect the results of the SDK's initialization and capability negotiation.